For an authoritative list of an organization's wallets in TRES Finance, and the date each one was added to TRES, the tres-report-advisor skill of the TRES Finance plugin for Claude Code names the Organization Wallets report, calling it the "single source of truth for the wallet inventory." This Reference Reports export, `INTERNAL_ACCOUNTS`, has 11 columns on a lone raw_data tab. Among them are Added Date, Is Active, Status, Type, Tags, Wallet Name, Wallet Address, Platform(s) and Total Fiat Value ($).